Diego maintains a bookkeeping helper that runs on Claude through Amazon Bedrock. To give follow-up questions some context, he saves everything the customer types and resends it, but he throws away Claude's replies after showing them on screen.

His history is only half complete. The message list sent to Claude on Amazon Bedrock should contain all previous exchanges: the user messages and also the assistant responses, which are Claude's own earlier replies. Neither Bedrock nor Claude stores those replies, so they exist in the next request only if Diego puts them there.

A complete list for a small arithmetic chat looks like this:

- user: "What's 1 + 1?"
- assistant: "1 + 1 is 2."
- user: "And 3 more?"

Given all three messages, Claude can understand that "And 3 more?" means adding 3 to the previous result of 2.